**Q: My understanding of `ComputerToolsetConfigs` in the Claude Messages API is that I can skip the tools I don't want to change, but a key it doesn't recognize gets rejected. Is that accurate?**

Both parts are accurate. `ComputerToolsetConfigs` is the per-member configuration object for `computer_toolset_20260801`, where a member is one of the tools in the toolset. Every member tool is an accepted key, and wherever a member's key is absent, that member's defaults apply. You therefore list only the members whose settings you are overriding. Unknown keys are rejected, because the object's field set is the complete member set of this toolset version. A key that names no member of `computer_toolset_20260801`, a misspelled member name for example, falls outside that set.